**Four things a notebook's ending has to do**

To close a Claude cookbook notebook, an author returns to the learning objectives stated at the start, sums up the key points of what was accomplished, explains how readers can apply the lessons in their own context, and points to related resources or ideas worth pursuing. These four duties are named Recap, What was accomplished, Application guidance, and Next steps. They form the "must include" list for a Conclusion, a part marked "Recommended", in the cookbook-audit skill of the anthropics/claude-cookbooks GitHub repository.